Telling Claude which AWS KMS key to use takes one comparison and one paste. Compare the dialog's **Organization ID for the key policy** with your key policy and make sure the policy includes it. Then supply the identifier copied from AWS and click **Add**, bearing in mind that adding a key is irreversible for a Claude Enterprise organization. On both Claude Platform and Claude Enterprise, the identifier for a customer-managed encryption key (CMEK) is the key's ARN, and its field is **KMS key ARN**.